The **HIPAA compliance** card, used to enable HIPAA readiness for Claude Platform on AWS, may not be visible in the Claude Console right after the private offer is accepted. It can take a day or more to appear. If it remains absent, or if the organization falls short of the requirements (an active private offer, no Zero Data Retention arrangement, the Admin role), the people to contact are the Anthropic account representative or the Anthropic sales team at claude.com/contact-sales.